Translators at a subtitling company type requests into a chat box, and the developer needs each request to reach an agent session that already exists. With Claude Managed Agents (beta) in the Rust SDK, input to a session is sent as an event. The handle comes from `client.beta().sessions().events()`, and methods under `client.beta()` add their beta header themselves.

The translator's words become a user turn through `BetaManagedAgentsEventParams::user_message`. That event goes into `EventSendParams` along with the session ID, and the `send` call is awaited:

```rust
use anthropic::types::beta::sessions::events::{BetaManagedAgentsEventParams, EventSendParams};

let events = client.beta().sessions().events();
let event = BetaManagedAgentsEventParams::user_message("Shorten these subtitles to two lines each");
events
    .send(EventSendParams::builder().session_id(&session.id).events([event]).build())
    .await?;
```

Tool confirmations and custom tool results travel through the same `send` call. Open the session's event stream before sending, since it delivers only later events.